**Internal-only AI systems can still be in scope**

An AI system used only inside a company should not be presumed outside regulatory reach. Most regimes are said to count employee data as personal data and to regard employee monitoring as consequential, and many draw their lines by risk tier, by affected population and by how consequential the decision is. These observations belong to the `aia-generation` skill, the AI impact assessment workflow in the ai-governance-legal plugin of Anthropic's anthropics/claude-for-legal repository.